**Redirecting OpenAI SDK calls to Claude**

To make an application built on an official OpenAI SDK reach Claude, a developer changes where requests go, which credential they carry and which model they name. Requests go to the Claude API at the base URL `https://api.anthropic.com/v1/`. The credential is a Developer API key obtained from the Claude Console, used in place of the OpenAI key. The model field holds a Claude model name, for example `claude-sonnet-4-6`. With these edits, the calls are handled by Anthropic's OpenAI SDK compatibility layer.